**Q: My Microsoft 365 connection in Claude was fine last week. Now it errors when Claude searches my Outlook mail. How can I tell whether our security policies are responsible?**

Read the error text. When a Microsoft Entra Conditional Access policy blocks a member who is already connected, the failure shows up at the moment Claude uses a Microsoft 365 tool. The error contains three things: an AADSTS code (for example, `AADSTS53003`), a note that the request was blocked by a Conditional Access policy, and a Trace ID and Correlation ID.

Pass all of it to your Entra admin. Both IDs can be searched for in Entra, and the AADSTS code indicates what kind of policy blocked the connector's request.